ElixirLS is the language server behind the Elixir LS plugin for Claude Code. It is the same language server used by popular editors such as VS Code and Neovim. With the plugin enabled, the compiler diagnostics, code navigation and language-aware analysis that Claude Code can access for Elixir code are therefore powered by the server those editors also use.